`managed-agents-2026-04-01` must not be added to a memory store call in Claude Managed Agents (beta). Memory store endpoints use `agent-memory-2026-07-22` in its place, and a memory store request that carries both headers returns a 400 error. Since the Anthropic SDK already sets the memory header on `client.beta.memory_stores.*` calls, adding the general Managed Agents header to such a call produces exactly the rejected pair.